**Quick one: what values go in `anthropic-version` and `anthropic-beta` for reading a Managed Agents memory store on Amazon Bedrock?**

Anthropic's example for the beta Retrieve a Memory Store endpoint on Amazon Bedrock sets `anthropic-version` to `2026-10-21` and `anthropic-beta` to `managed-agents-2026-04-01`. In curl, they are written as follows:

```bash
-H 'anthropic-version: 2026-10-21' \
-H 'anthropic-beta: managed-agents-2026-04-01'
```

The two values contain different dates, so take care not to swap them. The version header is a bare date, while the beta value begins with `managed-agents-`. Both headers are listed as optional for `GET /anthropic/v1/memory_stores/{memory_store_id}`, with `anthropic-version` typed as a string and `anthropic-beta` as an array of `AnthropicBeta` values.